**400 Bad Request and 409 Conflict in the Zoom REST API**

`400 Bad Request` marks an invalid request to the Zoom REST API. The common-errors reference of the partner-built Zoom plugin, in Anthropic's knowledge-work-plugins repository, gives its common causes as missing required fields, invalid JSON and validation errors, and advises checking the request body format and required fields. `409 Conflict` marks a resource conflict. The same reference attributes it to an email that already exists or to a duplicate operation, and its stated solution is to use unique identifiers.